Showing too many controls at the same time is avoided by grouping them by concern and tucking advanced ones into a collapsible section. For appearance, code and values are set in monospace, the interface uses a system font, chrome stays minimal, and the theme is dark. This guidance applies to the single-file HTML explorers made with `playground`, a skill in Anthropic's claude-plugins-official repository.